**If a response has several `wait` calls, does each need its own wording?**

One text serves them all. The Python program in Anthropic's async tool loop tutorial for the Claude Messages API picks a single answer per response and puts it in a `tool_result` for every `wait` call:

```python
if late_results:
    wait_answer = "A result arrived."
elif running:
    wait_answer = f"No news. The wait ended after {held_seconds} seconds."
else:
    wait_answer = "No call is running."
```

`late_results` holds the final results just collected from background calls, and `running` holds the calls still in progress. `held_seconds` is the length of the hold, the time that `wait` stayed unanswered, in whole seconds. The branches are checked in order, so "A result arrived." is chosen even when other calls are still running.